# Design note: why MCP Events is more than another notification

**Context.** Agents built on the Model Context Protocol (MCP) increasingly have to act on things that nobody requested, such as an incoming email, a repository push or a production incident. MCP itself is request-driven. Before the Events extension in SEP-3415 (created 2026-10-05), a client had two ways to notice a server-side change, polling or keeping a connection open, and servers lacked a standard vocabulary for what is watchable, with what parameters, and with what delivered content.

**Why existing notifications fall short.** They are content-addressed, which means that they point at a thing and say it changed. A URI changed, in the case of `notifications/resources/updated`, or a list changed, in the case of the `list_changed` family. An on-call agent needs a statement like "a P1 incident was created for service X". That requires subscription arguments to select the service, a payload to describe the incident and a schema for the payload, and the existing notifications have none of the three.

**Why one delivery mechanism is not enough.** The deployments that need events are disjoint:

- A stateless or serverless server cannot keep a connection per subscriber.
- A client behind NAT lacks a public endpoint for receiving callbacks.
- A battery- or cost-sensitive client should not poll.

Whichever single mechanism were picked, at least one of these would be stranded.

**Decision.** Events defines three delivery modes and makes none of them mandatory. Poll uses `events/poll` as a request/response call. Push uses `events/stream`, a long-lived request over which events arrive as notifications. Webhook, through `events/subscribe`, has the server POST events to a callback URL. Support is advertised separately for each event type.